A cloud engineer's company uses Claude through AWS. She copied a colleague's command for listing Anthropic's cases about flagged messages, but it points at `api.anthropic.com`. On Claude Platform on AWS, the List Review Cases endpoint, from the beta Claude API reference, has its own host, and the AWS region is part of the hostname: `https://aws-external-anthropic.$AWS_REGION.api.aws/v1/compliance/review/cases`. The path after the host is the same as on the Claude API. She sets `AWS_REGION` and runs:

```bash
curl https://aws-external-anthropic.$AWS_REGION.api.aws/v1/compliance/review/cases \
    -H 'anthropic-version: 2026-10-21' \
    --aws-sigv4 "aws:amz:$AWS_REGION:aws-external-anthropic" \
    --user "$AWS_ACCESS_KEY_ID:$AWS_SECRET_ACCESS_KEY" \
    -H "x-amz-security-token: $AWS_SESSION_TOKEN" \
    -H "anthropic-workspace-id: $ANTHROPIC_AWS_WORKSPACE_ID"
```

The region variable appears twice, once in the URL and once in the `--aws-sigv4` signing string.